**The `config` hash of a Ruby environment**

`config` is the hash that describes an environment in `client.beta.environments.create`, the Ruby SDK call for Claude Managed Agents environments. Its `type` key is set to `"cloud"` for a cloud environment. Its `networking` key holds a nested hash with a `type` of its own, here `"limited"`, plus two flags.

```ruby
environment = client.beta.environments.create(
  name: "my-dev-env",
  config: {
    type: "cloud",
    networking: {type: "limited", allow_package_managers: true, allow_mcp_servers: true}
  }
)
```